### When Claude Code opens signed out of a Claude apps gateway

An interactive `claude` session can start signed out of the Claude apps gateway you logged in through. Either the saved gateway session lapsed without a successful renewal, or the gateway rejects it now, as happens after its JWT secret is replaced. A gateway credential can also run out partway through a session when Claude Code is unable to renew it. In these cases Claude Code prints `Cloud gateway session expired — run /login to reconnect.` To recover, enter `/login` in the session and finish signing in through the browser.